Sometimes a Zoom user OAuth callback comes back and yet no token shows up in the Team Chat user demo. For this symptom the partner-built Zoom plugin's preflight runbook narrows the search to two things: how the callback validates the `state` value sent with the authorize URL, and the persistence path that saves the token to the session, database or demo local storage.